An artifact gap is a failure in which the tuned artifact of a Claude-powered app never gave the model a fact it needed. In the eval transcript, the model can be seen guessing or searching for that fact. Among the five buckets that `/claude-api hillclimb` uses for a stalled loop, this is the only one where the normal content rounds should continue. The other four (grader disagreement, harness/infra, structural, variance) each call for a different response.